An advisor scrolls through her chat history with her alternative investments assistant and finds a question she does not remember typing. She had run a skill from Anthropic's Claude for Financial Advisors plugin that morning, which may explain it. The plugin's file `ask-caisey.md` states that every question Claude sends to CAISey, CAIS's assistant, is one of the advisor's own CAISey threads. Each call to the `ask_caisey` tool opens or continues a thread in the signed-in advisor's CAISey history, and nothing there marks it as sent by Claude. Because the question sits among her own with no label, the file has every question read as the advisor would ask it. She should expect no marker that separates these threads from the ones she started herself.